**Q: `IMeetingVideoController` is listed as cross-platform in the Zoom Meeting SDK, so everything hanging off it is cross-platform too, correct?**

A: Not all of it. `IMeetingVideoController` itself is a cross-platform controller under `IMeetingService`, but two of its three children are marked as Windows-only. The singleton hierarchy guide for the Zoom Windows Meeting SDK, part of the partner-built Zoom plugin in Anthropic's knowledge-work-plugins repository, lists three Level 3 helpers, all leaves. `IMeetingCameraHelper`, which is the route for controlling a remote camera, carries no Windows marking. `ISetVideoOrderHelper` and `ICameraController` are both tagged for Windows. The platform label on the video controller therefore does not carry over to each helper beneath it.